# Troubleshooting: one organization's repositories are missing from Claude's GitHub picker

**Symptom.** GitHub shows as connected in Claude, but private repositories from a specific organization are absent. The repository picker may display a banner prompting you to authorize SSO.

**Possible cause.** The organization may require single sign-on (SSO). In that case every user has to authorize the Claude app for the organization separately. Until you do, GitHub filters the organization's private repositories from your view, although the connection otherwise works. The banner appears when Claude detects this state.

**Fix.**

1. Visit github.com/settings/applications and open the **Claude** entry.
2. Find the organization under **Organization access** and click "Grant".
3. If you see "Request" where "Grant" would be, you are not permitted to authorize the app yourself. A GitHub organization admin has to approve your request from the organization's OAuth application policy settings.

**What does not work.** Disconnecting GitHub in your Claude settings and connecting it again leaves the repositories missing. A fresh connection doesn't automatically authorize organizations that require SSO, so the steps above are still needed.

**Enterprise Managed Users.** For organizations on GitHub Enterprise Cloud with Enterprise Managed Users (EMU), connect GitHub while you are signed in with your managed account and have an active SSO session. An organization owner can also look at the Claude app under Settings > Third-party Access > GitHub Apps in the GitHub organization and verify two things: that the app has access to the repositories you need, and that no permission requests are pending.